`disableWorkflows` stopped blocking reviews in most cases with Claude Code 2.1.285, released September 29, 2026. Code Review's pull request reviews and the `/ultrareview` command were changed to run even when the setting is on. The exception is a machine running the review whose own administrator set `disableWorkflows`, through MDM or the managed-settings file.